**Q: I installed the claude-for-msft-365-install plugin. What is the consent command for?**

`/claude-for-msft-365-install:consent` gives you the Azure admin consent URLs for the Claude Office add-in. The plugin lives in the GitHub repository anthropics/financial-services and helps admins configure the add-in to call their own cloud. The consent command covers two one-time tenant approvals. One is for Entra SSO, which lets users sign in to the add-in through Microsoft Entra. The other is for Outlook's access to Microsoft Graph, the route by which Claude for Outlook reads mail and calendar. In each case a Global Admin opens the URL and accepts, which approves the access for the tenant.